To avoid duplicating process documentation that already exists, Claude is instructed to search for it and update it, and also to publish the finished standard operating procedure (SOP) to the user's wiki. These instructions apply when a knowledge base tool, written as the placeholder `~~knowledge base`, is connected. They come from `/process-doc`, a skill in the Operations plugin of Anthropic's anthropics/knowledge-work-plugins repository.